**Writing onboarding notes for our team: which API do the `mcp-client-*` headers belong under?** *I have one heading for the Messages API and one for Managed Agents, since MCP tunnels work with both.*

Put them under the Messages API. Two APIs support MCP tunnels on Claude Platform, both in research preview on all models, but the required headers `mcp-client-2026-11-21`, `mcp-client-2026-09-15` and `mcp-client-2025-11-20` name only the Messages API. A Messages API request sends one of the three. Claude Managed Agents is not named for any of them.

Under your Managed Agents heading, describe the Claude Console route to a private Model Context Protocol (MCP) server: create a session on the Sessions page, select **Create new agent**, choose the tunnel under **MCP servers**, then fill in the **Subdomain** and **Path**.